The MCP connector departs from the usual naming of Anthropic-provided tools on the Claude API. Its `type` is plain `mcp_toolset`, with no date suffix, and the version of this server tool is conveyed in the `anthropic-beta` header. Three values exist: `mcp-client-2026-11-21`, `mcp-client-2026-09-15` and `mcp-client-2025-11-20`. Send one that your platform accepts, for example:

```
anthropic-beta: mcp-client-2026-11-21
```